**Startup and shutdown order in a Zoom Meeting SDK program on Windows**

COM comes up first and goes down last in a Zoom Meeting SDK for Windows program laid out the way the Zoom plugin's skill shows. Between those two points, the program reads its config, initializes the SDK, authenticates using a JWT, runs the Windows message loop and then cleans up the SDK. The zoom-meeting-sdk-windows skill brackets this sequence in its `main()` with `CoInitialize(NULL)` and `CoUninitialize()`.

```cpp
CoInitialize(NULL);
LoadConfig();
InitMeetingSDK();
AuthenticateSDK(sdk_jwt);
// message loop
CleanSDK();
CoUninitialize();
```